A dependency map of a legacy system can only reflect files that are actually present, so gaps in the tree need to be found before mapping starts. Four kinds of gap matter: unresolved copybooks, headers or imports, which get counted with the top names listed; deployment and configuration descriptors; data definitions like DDL, schemas, record layouts and ORM mappings; and load modules, jars or DLLs shipped without source, which are flagged at once. In Anthropic's code-modernization plugin for Claude Code, this survey is Check 4 (Source completeness) of the modernize-preflight command.